**Top-level `duration_ms` on `SDKTaskNotificationMessage`**

`duration_ms` appears in two places on the TypeScript Agent SDK's `SDKTaskNotificationMessage`, the message sent when a background task ends: at the top level and inside the `usage` object. The top-level field is the one that shows how long a shell command ran. It requires Agent SDK v0.3.334 or later. Claude Code leaves it out for a command it couldn't time, such as one that failed to start.

```typescript
function shellRuntime(message: SDKTaskNotificationMessage) {
  return message.duration_ms; // not message.usage?.duration_ms
}
```